**Claude Code has opus, sonnet, haiku, fable, best and default. Which do I choose?**

*I just want to start coding and the list is confusing. Surely `best` is the strongest?*

These are model aliases, short names that pick a model without a version number. Despite its name, `best` simply uses the same model as `opus`. For most coding and other complex, multi-step work, `opus` is the recommended place to start. Choose `sonnet` for lighter tasks with a clear scope, and `haiku`, the fast and efficient option, for simple ones. Reserve `fable` for your hardest and longest-running tasks. The `default` alias, given to the `--model` flag or the `/model` command, returns you to your account's runtime default.